A script that vets a Claude Code subagent's Bash calls first has to learn which command is about to run. It gets that from standard input, where Claude Code writes a JSON payload for the hook command. Capturing stdin with `cat` and querying it with `jq` yields the command text:

```bash
INPUT=$(cat)
COMMAND=$(echo "$INPUT" | jq -er '.tool_input.command // ""') || { echo "Blocked: can't read hook input" >&2; exit 2; }
```

The field being read, `.tool_input.command`, is part of the hook input that a `PreToolUse` hook on Bash receives.